Section 9.4.6, Planned Interim Analyses, in protocols drafted with Anthropic's clinical-trial-protocol skill (anthropics/healthcare) records three basics when interim looks at the data are planned. It states their purpose (efficacy, futility or safety monitoring), their timing (percent enrollment, months or number of events) and how many there are. The Data and Safety Monitoring Board (DSMB) conducts the analyses, investigators and the sponsor remain blinded, and the DSMB recommends whether to continue, modify or terminate the trial.